Covered Models are a group of Claude models, Claude Opus 5.6 among them, that require 30-day data retention. On Claude Models on Google Cloud (Anthropic managed), this means a zero data retention (ZDR) arrangement might not apply to every model. The exception is an organization that qualifies to use Covered Models under ZDR, and your Anthropic account representative can tell you whether yours does. Without that qualification, either keep ZDR-dependent workloads on a model that lacks the requirement or look at the other ways to use a Covered Model.